**Cmd+K (Ctrl+K) inside a link in Claude Docs**

Cmd+K on a Mac, or Ctrl+K on Windows, is the Link shortcut in Claude Docs. When the cursor is inside an existing link, the shortcut opens that link's actions. There are four of them: open, copy, edit, and remove. The cursor has to be within the link for this set of actions to come up.